An IT administrator named Tobias is asked by his colleagues what the assistant in their Slack channel draws on when it joins a discussion uninvited. The assistant is Claude, added through Claude Tag, the Anthropic product that puts Claude in a Slack channel.

Anthropic answered his question on August 13, 2026, in the article "Claude Tag now reads even more of the room." Under the update announced there, Claude uses three inputs to decide when to contribute: context from across the channel, its memory, and the standing instructions that users have given it. Claude now looks at all messages in the channel to understand the full context, so that it can more accurately determine whether to participate unprompted. Tobias can tell his colleagues that the decision no longer rests on a single message, as it did before the update.